An authentication error in a Ruby application whose Claude API calls worked earlier can come from an expired access token. This applies when the credentials came from a command-line sign-in, because the Anthropic Ruby SDK leaves the saved token unrenewed. The sign-in command with this limitation in Ruby is `ant auth login`.